Not every call for Compliance API activity records is authenticated with a key. A direct request to `https://api.anthropic.com/v1/compliance/activities` carries one in `x-api-key`, but in two environments both the base URL and the credentials come from the hosting platform instead. The environments where Activity Feed requests follow this platform-supplied pattern are Claude Models on Google Cloud (Anthropic managed) and Claude Platform on AWS.